Work submitted through Message Batches on Claude Mythos 5.1 cannot refresh its cached prefix with a `max_tokens: 0` keep-alive, since that combination is rejected. A request that sets `output_config.format` for structured outputs faces the same barrier. When such requests share a prefix and start 5 to 60 minutes apart, the right setting is the 1-hour prompt cache TTL (time-to-live), written as `"cache_control": {"type": "ephemeral", "ttl": "1h"}`. This exception also covers Claude Mythos 5.2, Claude Fable 5.2 and Claude Fable 5.1.